**Q: Once the commit wave returns in a /math-proof:siege run, where does the final proof.md come from?**

The FINALIZE BRIEF of the math-proof plugin's siege skill has the judge assemble it from the best commit result, found among the `DIR/r3_q*.answer.md` files in the run directory DIR. If no commit query produced anything better than the draft, or if no results exist, the judge finalizes from the draft instead. Before writing the final `DIR/proof.md`, it saves the incoming draft as `DIR/judge/finalize_previous_proof.md`. Where the verify query, the step-by-step check of the draft, found gaps, the judge repairs what it can from the material it has. It also uses `python3` to check every concrete computational claim it relies on.